Each matter's files sit in their own folder, `matters/[slug]/`, and the name in that path has to be checked for uniqueness against the matter log `_log.yaml` before writing begins. The naming convention is lowercase words joined by hyphens with the year last, as in the sample values `ftc-inquiry-2026` and `acme-v-us-2026`. Claude is given this slug rule by the `/matter-intake` skill, part of the litigation-legal plugin in anthropics/claude-for-legal.